**Q: How often does Zoom raise the bar on old SDK versions? I'm planning releases for a Contact Center integration and want to avoid surprises.**

Quarterly, according to the Contact Center runbook in the partner-built Zoom plugin from Anthropic's knowledge-work-plugins repository. It says Zoom enforces minimum SDK versions on the first weekend of February, May, August and November.

The runbook pairs that schedule with a pre-release habit: re-check the docs and the changelog before you release, because naming and signatures can drift. It also tells developers to watch for deprecations, citing the iOS callback `onService:error:detail:`, which is deprecated in favor of `onService:error:detail:description:`.